**Self-check: four questions on Claude paid plan billing**

**1. A Claude Ultra subscriber who bought on the web gets paid on the 1st and wants renewals to fall on the 2nd. What can be done?**
The billing date of a Pro, Max, or Ultra subscription can't be changed directly. The subscriber can unsubscribe and then resubscribe on the 2nd, which sets up a new monthly billing cycle on that date. Any unused limit resets should be used before the current plan ends, as Anthropic does not guarantee that they will be there after resubscribing.

**2. Which payment types can that person use when resubscribing?**
On the web, only a credit or debit card is accepted. For a subscription made through Claude for iOS or Claude for Android, the options are determined by the Apple App Store or Google Play.

**3. Someone paid for Claude Pro, Max, or Ultra and sees a free account. Which two things should be checked?**
One is the login email, since the paid account may belong to a different address; signing in with alternative emails tests this. The other is a payment failure that downgraded the account, which is checked in Settings > Billing by confirming the recent payment status and updating the payment method or billing details if needed.

**4. Where does a Max, Ultra, or Team subscriber see monthly API credits, and can API usage land on the plan's bill?**
The credits are visible in the Claude Console, where the linked Console organization's Billing page shows each credit's amount and expiry date. Usage is never charged to the Claude plan.